Someone on Ingrid's team issued a delete for a connected bucket entry, and it still appears in the listing. Ingrid, the team lead, asks whether they can change their minds and attach it again.

The answer is in `status.draining.removal_started`, a read-only Boolean on items of the `anthropic_beta_external_storages` data source in the Anthropic Terraform provider (public beta). It is true once a delete has started removing the External Storage, and that removal can't be undone. From then on the storage can't be attached, and another delete finishes the removal.

For an item `s` whose `draining` block she is inspecting, the path is:

```hcl
s.status.draining.removal_started
```

If Ingrid sees `true` there, reattaching that storage is not possible, and the remaining step for her team is a further delete to complete the removal.